**Briefing: the Qlik listing in the Claude Marketplace**

Qlik has a listing in the Claude Marketplace at claude.com/marketplace/plugins/qlik, under the tagline "Unlock the power of your trusted data from Qlik." The listing offers a connection between Claude and a user's Qlik Cloud tenant, so that the user can work with trusted, governed data and analytics from Claude. It calls the integration Qlik MCP.

The listing describes four kinds of work.

*Discovery and inspection.* A user can search and explore three kinds of Qlik content: apps, datasets and data products. The user can also inspect schemas, profiles and trust scores.

*Querying.* Data can be queried and filtered with natural language.

*Dashboard building.* Dashboards are assembled by creating sheets, charts and KPIs.

*Governance.* Governed assets can be managed through the same connection. The examples given are glossary terms, master dimensions and master measures. Lineage can be traced end-to-end.

These capabilities cover both reading and writing. Searching, inspecting, querying and tracing lineage look at content that already exists in the tenant, while dashboard building and asset management add to it or change it.

The listing also states the purpose of the pairing: "Qlik MCP combines Claude's reasoning with Qlik's analytics engine so decisions are grounded in your organization's approved data." In that description, Claude contributes the reasoning, Qlik contributes the analytics engine, and the data comes from what the organization has approved.